**My company would like to get someone into the FDE Residency. Is it open, and who do we talk to?**

The Frontier Deployed Engineer (FDE) Residency, the first program in Anthropic's Claude Frontier Academy, is in early access with a select group of customers and partners. Anthropic expects to expand the program to meet demand. In the meantime, you can register your interest, and the route depends on your relationship with Anthropic. Customers do so through their Anthropic account team, while partners go to their partner manager. Keep in mind that Academy programs are nomination only, with a high bar for each one.